The material-contract-schedule skill, from the corporate-legal plugin in Anthropic's claude-for-legal repository, tells Claude to check `## Matter workspaces` in the practice-level CLAUDE.md. If `Enabled` is `✗`, which is the default for in-house users, Claude uses practice-level context and the matter machinery stays invisible. If workspaces are enabled but no matter is active, Claude asks which matter the work is for, and the user either says `practice-level` or runs:

```
/corporate-legal:matter-workspace switch <slug>
```